**Q: I just built a skill and want to push it to my whole company in Claude. Can I just upload it in the admin settings and fix problems later?**

Try it on your own account first. On Claude Team and Enterprise plans, a skill that an owner adds through **Organization settings > Plugins & skills** is provisioned to all users in the organization immediately, and owner-provisioned skills are enabled by default for everyone. Any flaw reaches your colleagues as soon as the upload finishes.

The recommended order is to upload the skill for yourself, test it, and confirm that it behaves as you expect. Once it does, distribute it organization-wide by clicking "Add," choosing "Upload a skill," and selecting a .zip file that includes a SKILL.md file.